`claude -p` sessions and Python Agent SDK sessions changed their starting permission mode in Claude Code 2.1.285, released September 29, 2026. When they run on a third-party provider or with telemetry off, and no permission mode is configured, they start in auto mode, as interactive sessions do. Passing `--permission-mode` still overrides that default.